**A JuzPost post failed. How do I find out why from Claude?**

Use the `/queue` command in the JuzPost - Social Media Scheduler plugin for Claude. It shows the JuzPost queue, which covers three kinds of posts: scheduled, failed and draft. For any failure, the command also gives the reason. `/queue` is one of the plugin's two commands. The other is `/post`, which drafts and schedules one social media post from a short brief, with confirmation before it is scheduled. Sign-in, disconnected-connector, workspace or access problems with the JuzPost tools are handled by the plugin's setup skill.